**Largest aspect-preserving fit: how Claude picks a resize target**

The resize target for an oversized image in the Claude API is the largest size that keeps the aspect ratio and satisfies both the long-edge limit and the visual-token limit, where tokens are `ceil(width / 28) * ceil(height / 28)`. Scaling the long edge to its maximum checks only the first of those limits, so it does not predict the result. On the standard tier (all models other than Claude 4.7 and later, limited to 1568 px and 1568 tokens), 1920x1080 becomes 1456x819. The edge-only calculation gives 1568x882, which is wrong.